Real-time, AI-powered scam detection inside a conversation with Claude is what one Claude marketplace listing offers, with the Norton Genie AI assistant named as the backing for it. That listing belongs to the Norton plugin. Its short tagline reads "Verify scams from web & email", and the description of the detection as real-time and AI-powered is Norton's own claim.